`aws-external-anthropic:GetFile`, `aws-external-anthropic:ListFiles` and `aws-external-anthropic:DeleteFile` are the file actions that a Deny on `CreateFile` leaves alone. On Claude Platform on AWS, `GetFile` authorizes both metadata reads and content download, while the other two cover listing and deletion. For a workspace that must never hold files, a complete IAM lockdown denies these three together with creation:

```json
{
  "Effect": "Deny",
  "Action": [
    "aws-external-anthropic:CreateFile",
    "aws-external-anthropic:GetFile",
    "aws-external-anthropic:ListFiles",
    "aws-external-anthropic:DeleteFile"
  ],
  "Resource": "arn:aws:aws-external-anthropic:us-west-2:123456789012:workspace/wrkspc_01AbCdEf23GhIj"
}
```